**Claude Code temporary files that outlast a restart of an SSH host**

Pasted images, background task output, and other temporary files from Claude Code can still be present after the host of a Claude Desktop SSH remote session restarts. This applies to Linux and macOS hosts on which Claude Code is unable to use its own folder in the host's temporary directory. In that case, it writes the files to a location in the SSH user's home directory that a restart leaves intact, `~/.ccd/t/`.